**`isError`, `structuredContent` and `content` in an MCP tool result**

In a tool call result shown by the MCP Inspector, `"isError": false` means the call worked. For a result like the list of rooms below, the MCP Python SDK sends the data in two fields. `structuredContent` holds it as JSON. `content` holds the same JSON as text, for apps that read only `content`.

```json
{
  "content": [
    {
      "type": "text",
      "text": "{\"available_rooms\":[{\"id\":3,\"name\":\"Room 215\",\"seats\":12}]}"
    }
  ],
  "structuredContent": {
    "available_rooms": [
      {
        "id": 3,
        "name": "Room 215",
        "seats": 12
      }
    ]
  },
  "isError": false
}
```